To trim spending, a crossword app switched its hint engine from Claude Opus 4.8 to Haiku 4.5. The 3K-token style guide had been reused across requests before the switch, and now it is processed in full each time.

Prompt caching on the Claude API needs a minimum prefix length, and Haiku 4.5 shares the highest one, 4096 tokens, with Opus 4.6 and Opus 4.5. The minimum does not move in one direction across generations: the older Opus 4 needs 1024, and Claude Opus 5 needs 512.

A 3K-token prompt with a `cache_control` marker therefore caches on Claude Opus 5, Opus 4.8 and Sonnet 4.6, yet silently fails to cache on Opus 4.6 or Haiku 4.5. The only sign is `cache_creation_input_tokens: 0`. Any cost comparison for the crossword app should price Haiku 4.5 as uncached unless the stable prefix reaches 4096 tokens.